After updating a saved translation helper, a localization engineer named Jonas wonders which revision of it the main agent will spawn. He needs the identifier and revision number of every saved helper that agent can use.

The `anthropic_beta_agent` data source in the Anthropic Terraform provider (public beta) lists them at `multiagent.multiagent_20261001.subagents.enabled.predefined_agents`. Predefined agents are saved Claude Managed Agents agents that this agent can spawn as session threads. Every entry in the list has two read-only attributes: `id`, a String, and `version`, a Number. The version is there because each predefined agent is resolved to a specific version.

```hcl
data "anthropic_beta_agent" "main" {
  agent_id = var.agent_id
}

output "predefined_subagents" {
  value = data.anthropic_beta_agent.main.multiagent.multiagent_20261001.subagents.enabled.predefined_agents
}
```

Jonas finds the entry whose `id` matches his translation helper and compares its `version` with the one he expects.